Rosa is the developer at a dog-grooming chain. Her MCP server lets Claude book appointments, and her manager wants it usable from the Claude app by Friday. Her plan is to put it online today, keep the address quiet, and sort out logins afterwards.

That order is backwards, because without sign-in anyone who has the URL can call the tools and make bookings. Hosting an MCP server for the Claude app takes four steps, in this order:

1. Add sign-in.
2. Accept requests over the network, which in the MCP Python SDK means setting `host="0.0.0.0"` and `allowed_hosts`.
3. Deploy to a hosting service that handles HTTPS.
4. Enter the URL in the Claude app.

Sign-in comes before hosting unless all the tools are safe for anyone to use, which Rosa's booking tool is not.